A team behind a translation-review agent is installing on Kubernetes and asks how the pods that run tools come to trust the component that assigns their work.

In self-hosted Claude Managed Agents, that component is the dispatcher. It serves a TLS certificate that the sandboxes trust, which the team generates with `openssl`: an EC P-384 key, valid for 825 days. In the namespace `cma`, the certificate and key become the Secret `cma-dispatcher-tls`, and the certificate also becomes `ca.crt` in the ConfigMap `cma-dispatcher-ca`.

```bash
(umask 077 && openssl req -x509 -newkey ec -pkeyopt ec_paramgen_curve:P-384 -pkeyopt ec_param_enc:named_curve -nodes -days 825 \
  -subj "/CN=cma-dispatcher.cma.svc" \
  -addext "subjectAltName=DNS:cma-dispatcher.cma.svc,DNS:cma-dispatcher.cma.svc.cluster.local" \
  -keyout tls.key -out tls.crt)
kubectl -n cma create secret tls cma-dispatcher-tls --cert=tls.crt --key=tls.key --dry-run=client -o yaml | kubectl apply -f - &&
kubectl -n cma create configmap cma-dispatcher-ca --from-file=ca.crt=tls.crt --dry-run=client -o yaml | kubectl apply -f - && rm -f tls.key
```

The final command deletes the local `tls.key` only after both objects are applied.